A developer of an event-ticketing tool has finished the code for people who click **Continue with Claude**, but the dialog box with that button is still off for his listing. He needs a way to trigger the path himself.

Signing in with Claude is in beta, and connector sign-up can be checked on a test server by adding the parameter by hand. Using his test Claude account, he adds the test server to Claude as a custom connector and connects it. When the browser reaches his authorization endpoint, he appends this to the URL and loads it again:

```text
&idp_hint=claude
```

That parameter is what the button adds to Claude's request, and it asks the server to sign the person in with Claude and skip the login form. If the endpoint redirects at once, he copies its URL from the browser's network panel. If he built an optional **Continue with Claude** page, he clicks its button.